Developers who want to cap fetches, filter domains, enable citations or limit content size in a Claude Messages API request configure all of it in one place. The settings `max_uses`, domain lists, `citations` and `max_content_tokens` belong on the entry in `tools` that enables fetching, which is the tool named `web_fetch`. With the Python SDK, the list passed as `tools` looks like this:

```python
tools = [
    {
        "type": "web_fetch_20250910",
        "name": "web_fetch",
        "max_uses": 5,
        "citations": {"enabled": True},
    }
]
```